Single-end data leaves the `fastq_2` field blank, because that column, the absolute path to R2, is the only optional one of the four. Every row still needs a `sample` name (alphanumeric, with underscores permitted), an absolute path to R1 in `fastq_1`, and a `strandedness` value. These rules define the CSV samplesheet that nf-core/rnaseq 3.22.2 reads, as documented by the nextflow-development skill in Anthropic's Bio-Research plugin. A header and a row with both read files look like this:

```csv
sample,fastq_1,fastq_2,strandedness
TREATMENT_REP1,/path/to/treat1_R1.fq.gz,/path/to/treat1_R2.fq.gz,auto
```